**Q: Just starting with async tools on Claude Platform. Got links?**

Async tools have seven pages of their own:

- `https://platform.claude.com/docs/en/agents-and-tools/tool-use/async-tools.md`
- `https://platform.claude.com/docs/en/agents-and-tools/tool-use/make-tool-calls-async.md`
- `https://platform.claude.com/docs/en/agents-and-tools/tool-use/async-tool-loop.md`
- `https://platform.claude.com/docs/en/agents-and-tools/tool-use/handle-async-tool-output-safely.md`
- `https://platform.claude.com/docs/en/agents-and-tools/tool-use/manage-async-tool-calls.md`
- `https://platform.claude.com/docs/en/agents-and-tools/tool-use/async-tools-with-other-features.md`
- `https://platform.claude.com/docs/en/agents-and-tools/tool-use/async-tool-errors.md`

All seven share a folder with the tool use overview, `https://platform.claude.com/docs/en/agents-and-tools/tool-use/overview.md`. If tool use in the Claude API is also new to you, begin with that overview, because it covers the basics: the tool definition schema, the `tool_choice` options and handling tool results. After that, move on to the async pages, including the ones on errors and on handling output safely.